The `pia-generation` skill in the privacy-legal plugin of anthropics/claude-for-legal reads the `## Matter workspaces` setting in the practice-level CLAUDE.md. If `Enabled` is `✗`, the default for in-house users, the skill works from practice-level context and the matter machinery stays invisible. If the setting is enabled and no matter is active, the skill asks which matter the work is for, and the user either says `practice-level` or runs:

```
/privacy-legal:matter-workspace switch <slug>
```